**Server tools and retried resuming requests**

Server tools can run a second time when a resuming request is retried. In Resumable Messages (Claude API, beta), a resuming request is the call that sends a paused turn's token back so Claude can carry on. If that call fails and you send it again, two consequences are possible: the retry may repeat server tool runs, and it is billed if the API serves it. Account for both before adding automatic retry logic around resuming requests.